**Why Claude Code may fetch a self-hosted repository URL as JSON**

If you give `claude plugin marketplace add` the web address of a repository on a self-hosted git server and leave off `.git`, Claude Code tries to fetch that address as a `marketplace.json`. Any HTTP or HTTPS URL outside the recognized git forms is handled this way, as a `url` source. Adding the `.git` suffix switches the behavior to a clone.

```bash
# Fetched as a marketplace.json
claude plugin marketplace add https://example.com/repo
# Cloned as a repository
claude plugin marketplace add https://example.com/repo.git
```